**Q: We're setting up a self-hosted sandbox environment with the Claude API. I've been assuming I have to write my own loop that polls for work, acks it and sends heartbeats. Is that right?**

No. The SDKs and the CLI provide a pre-built environment worker that orchestrates sessions with self-hosted sandbox environments. That worker calls three of the Claude API's beta Environments Work endpoints automatically: Poll for Work, Acknowledge Work and Record Heartbeat. The API reference carries the same note on each of the three: "They are included here as a reference; you do not need to invoke them directly." With the pre-built worker running, those calls happen without code of your own.